You can tell from a GitHub pull request's labels whether Claude Code's PR Steward agent is busy or only watching. During a piece of work, such as fixing a failed test, the pull request carries `claude-pr-steward-is-working`. The agent takes that label off when the work is finished, but this doesn't mean it has left the pull request, because it goes on watching. The label that shows the watching state is `claude-pr-steward-watching`.